"Tokens signed by issuer X, with claims that look like Y, may act as service account Z." That sentence is the trust statement an organization must express before its workloads can trade identity tokens for Claude API access. In the Claude Console, X is a federation issuer with an `fdis_...` ID, Z is a service account with an `svac_...` ID, and a federation rule with an `fdrl_...` ID supplies Y and links the two. These are the three resources of Workload Identity Federation, and no workload can federate until all of them are configured.